It is tempting to put every Claude Platform on AWS permission into a single IAM statement whose resource is `arn:aws:aws-external-anthropic:*:*:workspace/*`. That suits actions like `GetWorkspace` or `CreateInference`, but it doesn't suit the action for listing workspaces. Listing is scoped to the account, and a workspace ARN attached to an account-scoped action does nothing. The fix is a second Allow statement with `"Resource": "*"` that holds `aws-external-anthropic:ListWorkspaces`.